A developer named Inês builds a trip-planning assistant in Python. Early in a chat it only needs search functions, and booking functions matter once the traveler picks a flight. Her workaround is to end the chat and open a new one with a different function list.

Mid-conversation tool changes fit her case, and the Anthropic Python SDK added the pieces in two releases. Version 0.120.0 (2026-07-24) added tool addition/removal blocks and `tool_change` events. Version 0.121.0 (2026-08-07) added the beta named `mid-conversation-tool-changes-2026-07-01`.

Inês needs 0.121.0 or later to have both the blocks and the beta value in the SDK. The date inside the beta's name, 2026-07-01, is part of the identifier and differs from the date of the SDK release that added it. It was added as a beta, so she treats it as one when planning.